Skill sharing on Claude Team and Enterprise plans lets a user give other people access to a skill, which is a saved set of instructions for one task. An HR specialist who built a `/first-week-plan` skill, for example, can share it with the People partners on the team. The option has one stated exception: it is not available when skill sharing is turned off for the organization.